**Registered the key with Anthropic: anything left?**

*Q: Our Google Cloud KMS key is created and registered with Anthropic. I figured registration covers the whole Claude Platform organization, including the workspace we launch next week. Am I finished?*

You've completed the first of two stages. Setting up a customer-managed key (CMEK) means creating the key in your key management service and registering it with Anthropic, then attaching it in the Claude Console to each workspace that will use it. Registration doesn't replace that per-workspace step.

Attach the key to the new workspace before launch. On a workspace that already serves traffic, the key can take up to a day to take effect. Confirm you've picked the right key, because the attachment is permanent.